Writing a fair prompt for a Claude eval case involves three habits. Spell out each output, filename and format that is required. Stop short of listing the steps, so that real decisions remain for the model. Use clear language, so that difficulty comes from the problem and the score does not reward decoding a murky request. Neglecting the first habit produces an under-specified case, neglecting the second an over-specified one, and neglecting the third a test of prompt-deciphering.